**Q: Steps in the nextflow-development skill's GEO/SRA guide?**

Five, in this order. The GEO/SRA data acquisition guide, which belongs to the nextflow-development skill of Anthropic's bio-research plugin, begins with Step 1, fetching study information about the GEO dataset. Step 2 is reviewing the sample groups. Step 3 downloads the FASTQ files that hold the raw reads. Step 4 generates a samplesheet compatible with nf-core pipelines, and Step 5 runs the nf-core pipeline. After those numbered steps, the guide also has parts on supported pipelines, supported organisms, a complete example and troubleshooting.